**I see `start_new_session=True` in the Python shell example for Claude's bash tool. So hung commands are already taken care of?**

Not yet. That argument only prepares for a timeout: it puts the shell in its own process group, so that a timeout can kill every child process.

```python
self.process = subprocess.Popen(
    ["/usr/bin/env", *unset, "/bin/bash"],  # unset: -u flags for Anthropic credentials
    stdin=subprocess.PIPE,
    stdout=subprocess.PIPE,
    stderr=subprocess.STDOUT,
    start_new_session=True,
    text=True,
)
```

Anthropic's minimal `BashSession` class, which holds this persistent shell for the Claude API's bash tool, leaves the timeout itself out. A complete implementation has to add one. When a command hangs, for example while waiting for input, your application should kill the shell together with all the processes it started, and then restart the session.